Retrying an unchanged body will not clear a Claude Messages API 400 that says a `thinking` block is bound to a different conversation; each resend meets the same failure. No output precedes the rejection either. The error text itself proposes removing the block or switching to `"drop_block"`. This is how a preserved-thinking prefix mismatch behaves on a model such as Claude Mythos 5.2 when `prefix_mismatch_behavior`, part of the `thinking-binding-controls-2026-08-01` beta, is `"error"`.